**Q: Odd one: my own company's agents show up as `organization_not_in_config` in the Claude Tag gateway sample's log, even though I pinned a few of our agents already. Why?**

Check the control subject in your config. In anthropics/claude-tag-wif-gateway-sample, your own unmapped agents log `organization_not_in_config` while the control subject still holds the example's placeholder organization ID. Replace it with the **Control subject** from the **Connect a gateway** dialog in Claude Tag admin settings. The agents you pinned make no difference here, because other entries under `principals` do not count as naming an organization. A config with neither a control subject nor an `organization_principals` entry logs `unmapped_subject` for every unmapped agent.